**Briefing for plant managers: what to expect from Claude for Manufacturing setup**

*Subject.* The Claude for Manufacturing plugin is configured through an interview that its `onboarding` skill conducts. The plugin is a reference implementation, provided as is and not actively maintained.

*Who should sit in.* The interview addresses a plant manager, quality manager, supervisor or estimator, and it is not aimed at an IT admin. Claude's instructions are to speak that person's language and ask a single question at a time. Replying "I'd have to ask" is enough to answer a question in full.

*First questions.* You are asked what you use in four categories: orders and invoicing, design or CAD, maintenance, and documents and email. The questions are open and suggest no products, because sample names would look like a preference on the plugin's part. Type whatever you actually run, or say that you use nothing.

*Passwords and access.* Keep credentials out of the chat and enter them in connector settings. The skill bars Claude from taking them in conversation and from connecting a system for you. If an admin has to act and you cannot do it yourself, Claude is to tell you precisely what to ask for and from whom.

*Files.* Dragging a file into the conversation is a valid way to supply data on the first run. You confirm what it is, as with any export, and it is logged as "manual, not scheduled". The plugin's morning pulse runs unattended overnight, so it requires either a scheduled file or a live connector.

*Rates.* Commercial rates form group 10, the last group. They are asked for, shown to you once for a yes, and stored as confirmed in the plant profile unless they are set in the environment.